One stamped clip goes into products for two different customers, and each customer program demands its own paperwork from vendors. A supplier quality engineer wonders whether to combine the requirements into one tidy list for the quote request.

The `supplier-quote-request` skill in Anthropic's Claude for Manufacturing plugin does not combine them. Where clauses vary by customer program on the same part, Claude surfaces the variation and never merges the sets. In Step 4 it attaches the quality clause list at its current revision, because the skill holds that revision matters as much for clauses as for the drawing. The list covers certifications, material certs, first article inspection, PPAP submission level, certificate of conformance, right of access, change notification, retention and lot traceability. Claude reads `reference/quality-clauses.md` for this step.